**Q: Defining types for the memory tool's inputs. What's the field list for everything that modifies storage?**

Each request from the Claude API memory tool (`memory_20250818`) reaches your handler as a `tool_use` block whose `input` has a `command` field plus these:

| `command` | Other fields |
|---|---|
| `create` | `path`, `file_text` |
| `str_replace` | `path`, `old_str`, `new_str` (optional) |
| `insert` | `path`, `insert_line`, `insert_text` |
| `delete` | `path` |
| `rename` | `old_path`, `new_path` |

Two details affect your types. `new_str` may be absent, which means that `old_str` is deleted. `rename` has no `path` field, and it moves files and directories as well as renaming them. These types serve your own code only, because you don't define an input schema for an Anthropic-provided tool.